**Q: Do I have to type @Claude every single time I want Claude Tag to say something?**

No. Claude Tag replies without an @-mention in three kinds of places. It answers in one-to-one DMs, it answers in any thread it's already part of (unless you've quieted that thread), and it answers channel and group DM messages that it judges warrant a reply. In a channel, under the default setting, Claude reads the messages and replies to some of them on its own initiative.

Including `@Claude` in a channel message is therefore how you guarantee a reply, not a requirement for getting one. If you need an answer, tag it. If you leave the tag off, Claude decides for itself whether to respond.